# Troubleshooting: empty `content` or `incomplete_content` with Resumable Messages

Applies to Resumable Messages, a beta of the Claude API enabled with the header `resumption-2026-10-08`, when a response stops at `max_tokens` or the server timeout.

**Symptom: `content` is empty.**
At these stops, `content` lists finished blocks and nothing else. An empty list means that no block had completed when the response stopped.

**Symptom: `incomplete_content` is empty.**
This list normally shows the interrupted block from its start, typed as `incomplete_` followed by the block type. Three situations leave it empty:

1. The response stopped between blocks, so no block was interrupted.
2. The response stopped inside a `redacted_thinking` block. No incomplete type exists for that kind of block.
3. The request was streamed. A stream does not populate the field. It marks the cut-off block with `"incomplete": true` on `content_block_stop`, and code that reads raw events must keep that block out of `content`. The SDK's streaming helpers handle this by relocating the block from `content` into `incomplete_content`.

The third case looks like this on the wire:

```sse
event: content_block_stop
data: {"type": "content_block_stop", "index": 1, "incomplete": true}
```

**Symptom: a parser rejects an item's type.**
Six types are currently defined: `incomplete_text`, `incomplete_thinking`, `incomplete_connector_text`, `incomplete_tool_use`, `incomplete_server_tool_use` and `incomplete_mcp_tool_use`. The set is open, and new types can be added, so a parser should tolerate a type that it does not recognize.